A developer at an agricultural equipment maker plans an agent that digs through sensor dumps from tractors. His team already operates Kubernetes clusters and would like the agent's sandboxes to run there. He goes looking for a way to get started and does not know whom to ask.

The product that fits is self-hosted Claude Managed Agents, and access to it is by request. To request access, he contacts his Anthropic account team.

It is worth checking first whether colleagues have already done so. A developer who belongs to a Claude Console organization that already has access can sign in to the Claude Console at https://platform.claude.com and switch to that organization. If none of his organizations has access to self-hosted Claude Managed Agents, the Anthropic account team is the route for requesting it.